**Reading a name like `tickets___search_tickets`**

Three underscores split an MCP tool name into two parts in the Claude Managed Agents beta on Amazon Bedrock:

```text
tickets___search_tickets
```

The part on the right, `search_tickets`, is the tool. The part on the left, `tickets`, names the backend that provides the tool, which could be your own MCP server or an AWS Lambda function. Amazon Bedrock AgentCore Gateway assigns these names using the pattern `<target>___<tool>`, and the backend placed behind the gateway is called a target.